**Q: I maintain our admin and reporting tooling in Rust. What did Anthropic's SDK 0.3.0 change for workspaces, reports and webhooks?**

Version 0.3.0 of the Anthropic SDK for Rust, released on 2026-12-18, made several such changes. A Workspace's `safeguards_storage` gained the value `none`, for zero data retention. Claude Science joined the product filter of the usage and cost reports, and user analytics gained counts of connector file uploads and downloads. On the error side, the release added the code `schema_compilation_rate_limit_exceeded`. It also removed five webhook events that were never sent, so any handling you wrote for those events had nothing to receive.